**Q: `log` vs `mark` on `$.telemetry` in Claude Code: what's the difference? And once I await one, the data has reached the server, right?**

Not yet: in Claude Code's built-in `telemetry` mod, both calls resolve once the row is queued, and rows are sent later in batches.

```js
$.telemetry.log({ event, props })
$.telemetry.mark({ feature, kind, reason?, props? })
```

`log` queues one event as one first-party analytics row named `tengu_plugin_<event>`. `mark` records one use of a feature the way the CLI's own feature events do: the row is `tengu_feature_<kind>`, with a `feature_name` and the mark's properties beside it. The question marks above show that `reason` and `props` are optional in the shape of a mark, although the `sad` and `bad` kinds require a `reason`.